Priya leads a platform team at a logistics company. Her developers like handing tasks to Claude in the cloud, but the build cache and the staging inventory API are reachable only inside the company network, so people keep pasting API responses into prompts by hand.

Claude Code's self-hosted environments fit this need. A self-hosted environment runs Claude Code cloud sessions on infrastructure that the organization operates instead of on Anthropic's. Since the session executes inside Priya's network, Claude can call those internal services directly.

The feature is in public beta and is available on Team and Enterprise plans. Someone with the Owner role has to switch it on: they open the **Cloud environments** admin page at claude.ai/admin-settings/cloud-environments and turn on **Allow self-hosted environments**. If Priya isn't an Owner, she needs to ask one to enable it.